**Things (AppleScript)**, a Claude Desktop Extension that integrates Claude Desktop with the Things personal task manager, includes six tools for retrieving items from Things that are named as follows:

- `get_areas`
- `get_todos`
- `get_projects`
- `get_tags`
- `get_tagged_items`
- `get_recent`

These six are a subset of the 21 tools on the extension's Claude marketplace listing, which also names further `get_` tools such as `get_inbox` and `get_today`.